At a logistics company, a developer hosts the sandbox for a route-analysis agent on the company's own servers. She has started writing a shell loop that checks for new jobs every few seconds. She also plans to hand-write the code that processes each job.

Self-hosted sandboxes in Claude Managed Agents, configured with `config:{type:self_hosted}`, already come with named pieces worth learning before she continues. In code, these are `EnvironmentWorker.run`, `EnvironmentWorker.handle_item`, `environments.work.poller(drain)` and `beta_agent_toolset`. The `ant` CLI, Anthropic's command-line tool, has two related commands under its `beta:worker` name:

```
ant beta:worker poll
ant beta:worker run
```

Webhook-driven wake is part of the same feature, and it deserves a look as an alternative to her timed loop. The arguments and behavior of each piece are specified at `https://platform.claude.com/docs/en/managed-agents/self-hosted-sandboxes.md`, which she should read before replacing the script.